The `/*__EXT_APPS_BUNDLE__*/` placeholder marks the spot in an MCP-app widget's HTML where Anthropic's `build-mcp-app` skill inserts the ext-apps bundle. At build time the bundle is located through `createRequire(import.meta.url)`, read with `readFileSync(require.resolve("@modelcontextprotocol/ext-apps/app-with-deps"), "utf8")`, rewritten so that its exports land on `globalThis.ExtApps`, and substituted for the placeholder. The widget then destructures `App` from that global and creates the app inside an async IIFE (immediately invoked function expression):

```html
<script type="module">
/*__EXT_APPS_BUNDLE__*/
const { App } = globalThis.ExtApps;
(async () => {
  const app = new App({ name: "…", version: "…" }, {});
  // …
})();
</script>
```